**I launched Claude Code with `--agent`, so `agent_type` in my hook should always be that agent's name. Why am I seeing `"Explore"` on some calls?**

Those calls fired inside a subagent. For subagents, the subagent's type takes precedence over the session's `--agent` value, so a hook that runs inside an Explore subagent sees `"Explore"` even though you started the session with another agent.

The `agent_type` field, which holds the agent name in a hook's JSON input, appears under two conditions: the session uses `--agent`, or the hook fires inside a subagent. Your script shouldn't assume the value always equals what you passed to `--agent`, and it shouldn't count on the field when neither condition holds.